**Briefing: what the siege judge puts in its running summary**

*Setting.* In the math-proof plugin's `/math-proof:siege` skill, a judge directs a structured attempt, over several rounds, at a hard mathematics problem. Its queries are sent independently to a deep reasoning engine that has a very large thinking budget. When the result files return, the judge folds their findings into a running summary and then composes the next round.

*Required contents.* The plan brief, which instructs the judge, asks the summary to record established results with a citation of the file that showed each one (`round2_q3`, for instance), partial progress that looks promising, dead ends along with why each is dead, and the open gaps standing between the present state and the goal.

*Honesty.* The brief's stated reason for candour is that an overclaimed summary poisons every later round.

*Quoting result files.* Every finished result file ends with the line `=== END OF ANSWER … ===`. That line is bookkeeping rather than mathematics, and the judge omits it from whatever it splices or quotes.

*The closing section.* Each summary ends by naming where the next round should concentrate. The brief offers four directions:

- sharpen the strongest partial result;
- close the most load-bearing open gap;
- verify something the attempt now depends on;
- abandon a dead line for a fresh lens.

*Explore or exploit.* Early rounds usually explore, trying varied independent reformulations and approaches. Later rounds usually exploit, with focused attempts and verification of key steps. The decision rests with the judge in every round.